Projects is a Claude feature for organizing related documents into a knowledge base that Claude can reference across multiple conversations, which keeps context available throughout an analysis. For complex work in Claude for Financial Services, four practices are recommended. Create a separate project for each deal or investment thesis. Upload relevant source materials such as 10-Ks, investor presentations and financial models. Keep different analysis phases in dedicated project spaces. Use clear naming conventions so that items are easy to reference.